`drive.py`, the Playwright script in the `verify` skill of Anthropic's claude-quickstarts computer-use-demo, works through the Streamlit UI in a fixed order. It sets the model, picks a tool version, optionally sets the thinking mode, sends a prompt and waits for the loop to go idle. It then dumps the chat transcript and every HTTP exchange, meaning request headers and JSON plus response JSON. Values of the `authorization` and `x-api-key` headers are redacted before writing:

```python
txt = re.sub(r"(?im)^(`?)(authorization|x-api-key): .*$", r"\1\2: [REDACTED]", txt)
```